An engineering manager leads several product teams that all want to add AI features, but few of her developers have a machine learning background. She is looking for how another software company organized this.

AppFolio, a real estate software company that uses Claude in Amazon Bedrock, took what Anthropic's case study calls a platform-first strategy. It centralized critical functions such as ML ops (machine learning operations), security, and data governance, creating a foundation that any team could use safely.

Chief Scientist Christfried Focke described the effect: "It's made it less onerous on our developers who may not be ML experts." He continued, "They can now implement AI in a safe and sustainable way, which has really accelerated our impact to customers." The study says this strategy proved crucial when generative AI emerged.